**Q: Can a Claude Code plugin command save results somewhere so that later runs can compare against them?**

Yes. The plugin-features reference of the plugin-dev command-development skill (anthropics/claude-plugins-official) describes a plugin data management pattern and recommends it for commands that need persistent data storage. Its example keeps the data inside the plugin directory, in a `cache/` folder under `${CLAUDE_PLUGIN_ROOT}`, the variable that resolves to that directory's absolute path. The command allows `Bash(*)`, `Read` and `Write`, creates the folder with `mkdir -p`, and writes the date to `last-run.txt`:

```markdown
---
description: Save analysis results to plugin cache
allowed-tools: Bash(*), Read, Write
---

Cache directory: ${CLAUDE_PLUGIN_ROOT}/cache/

Analyze @$1 and save results to cache:
!`mkdir -p ${CLAUDE_PLUGIN_ROOT}/cache && date > ${CLAUDE_PLUGIN_ROOT}/cache/last-run.txt`

Store analysis for future reference and comparison.
```